Having read one specification cover to cover, a developer at a concert-ticketing startup starts on a client that downloads Anthropic's tamper-evident record of access events. A reviewer asks whether that one document is the full reference for the bytes the API returns.

A second one applies. The wire formats of the Access Transparency transparency log rest on both C2SP signed note (https://c2sp.org/signed-note) and C2SP tlog-tiles (https://c2sp.org/tlog-tiles). Between them they cover tiles, entry bundles, and checkpoints, the signed statements that commit to every entry so far through a Merkle tree hash.

Writing from scratch may be unnecessary: a tlog-tiles client that supports ECDSA note keys can compute proofs from the hash tiles, given a thin wrapper that sends the `x-api-key` and `anthropic-version` headers. The log is served through the Compliance API to eligible customers and is in beta, so endpoints and response shapes can change.